Outlook users complain that Claude sometimes pauses before it starts answering, and a performance engineer wants to see when output begins and where errors occur within each request.

Span events in Office agents telemetry supply those moments. They are timestamped markers on spans that capture lifecycle transitions and counter-equivalent signals, delivered to a custom OpenTelemetry collector (Claude Enterprise, or Amazon Bedrock, Google Vertex AI and gateway deployments):

- `agent.query`: `exception`, and `file_upload` with `file_id`, `mime_type` and `content_category`
- `agent.stream`: `first_token`, `stream_complete`, `stream_error`
- `agent.compaction`: `compaction_start`, `compaction_complete`, `compaction_error`
- `file.upload` (Claude.ai sign-in only): `exception`

The `exception`, `stream_error` and `compaction_error` events carry `exception.type`. For the pause, she compares the `first_token` timestamp with the start of its `agent.stream` span, which covers one API call to Claude.